The Optimization Function Selection reference in the scientific-problem-selection skill of Anthropic's bio-research plugin ends its questions about a scientist's values with the statement "There are no wrong answers—but alignment matters." It names three kinds of alignment. The project should match the user's value system. The evaluation framework, such as basic science, technology development or invention, should match the project type. Communication about the work should lead with that framework.